Claude Managed Agents runs on Claude Platform on AWS, where Anthropic operates the stack and AWS handles authentication, IAM-based access control and billing. The offering includes agents, environments, sessions, scheduled deployments, credential vaults, memory stores, webhooks, multiagent orchestration and self-hosted sandboxes. Sessions and self-hosted workers don't behave exactly as they do in first-party Claude Managed Agents. The differences concern reauthentication of autonomous sessions, memory stores in self-hosted sandboxes, and the way workers authenticate on self-hosted environments.